**`inference.model_fallback` and `inference_geo` at migration time**

`inference.model_fallback` and `inference_geo` both need attention before a self-hosted Claude Managed Agents server leaves the `anthropic` provider (the Claude API). Remove `inference.model_fallback`, the server setting that controls model fallback, since no other provider accepts it. For `inference_geo`, the agent field that pins where inference runs, confirm that the new provider operates in the pinned region. Once the switch is made, existing agents continue to run and still show their region, but the server ignores it and gives no warning.